**Q: I'm about to start building on Glean and would like Claude's help looking things up in their developer docs. I saw something called Glean Dev Docs in the Claude marketplace. Is it for searching the docs, and is it verified?**

Yes on both counts. Glean Dev Docs is a plugin listed in the Claude marketplace, and the listing carries the "Anthropic verified" label. Its job is to search the public Glean developer documentation. The listing names four kinds of material that it covers: APIs, SDKs, MCP, and integration guides for building with Glean. A developer working against a Glean API or following a Glean integration guide would use Glean Dev Docs to find the relevant pages in that public documentation.